**Comparison: effort on Claude Opus 5.6 versus Claude Fable 5.2**

Claude Opus 5.6 is meant for long-running agentic coding and knowledge work. Claude Fable 5.2 is meant for demanding reasoning and long-horizon agentic work, and its recommendations hold equally for Claude Mythos 5.2. Both Opus 5.6 and Fable 5.2 support the five levels of Claude Platform's effort parameter, which sets token spending per response. Adaptive thinking is always on for both, so effort is the primary way to manage thinking and cost.

| Question | Claude Opus 5.6 | Claude Fable 5.2 |
| --- | --- | --- |
| Starting level | `medium`, the default, set explicitly | `high`, the API default |
| Going lower | `low` where quality holds | `medium` or `low` where evals show quality holds |
| Going higher | When the quality gain is worth the cost | `xhigh` for the hardest long-running coding and agentic work, after a measured gain |

For Claude Fable 5.2, `high` already delivers most of the capability gain. Its `max` level optimizes for capability regardless of token cost, running slower and costing more than `xhigh`, frequently for little benefit. Save it for measuring the ceiling or for the rare job where neither time nor tokens matter.

Claude Opus 5.6 has concrete output limits to plan around. Thinking is charged against `max_tokens` even when its content isn't returned. Use the model's maximum of 128,000 tokens for agentic coding, begin at 64,000 for other work at `xhigh` or `max`, and stream responses with limits of that size.

A conversation need not stay at one level. On supported platforms, Claude Opus 5.6, Claude Fable 5.2 and Claude Mythos 5.2 offer per-message effort, a per-message `output_config` that switches levels mid-conversation and keeps the prompt cache intact.